You can give Claude Code a plugin catalog without hosting a marketplace file anywhere by writing the catalog directly into the `extraKnownMarketplaces` setting, a map from marketplace name to an object with `source`. If the map key is `your-marketplace`, the source's `name` has to be `your-marketplace` too, and a reserved marketplace name isn't allowed. The plugin list goes in `plugins`. The marketplace source type that works this way is called `settings`.